A real-estate assistant on Claude Sonnet 4.5 has long-running buyer conversations. Migrating to Claude Sonnet 5.6 means revising its system prompt and tool definitions, and the developer wonders whether open chats must be closed first.

They don't have to be. From Claude Sonnet 5, Sonnet 4.6, Sonnet 4.5, Sonnet 4 or Haiku 4.5, system prompt and tool changes can be made at the moment of switching.

One condition adds a step. Claude Sonnet 5.6 runs a Messages API prefix check, which by default returns a 400 error when content before a returned `thinking` block has changed. If a conversation already holds blocks from a model with preserved thinking, also drop the failing blocks. Send the `thinking-binding-controls-2026-08-01` beta header and set `prefix_mismatch_behavior` to `"drop_block"` inside `thinking.block_binding` until that conversation ends. The response lists dropped blocks in its top-level `input_transformations` array.